**How do I get started with Claude in Chrome? My company is on an Enterprise plan, if that matters.**

The basic setup has three steps: install the Claude in Chrome extension from the Chrome Web Store, sign in, and open the side panel. Your plan does matter. On Enterprise plans, Claude in Chrome is off by default, so it has to be enabled by an admin. Admins can turn it on and can also limit it to approved domains, which means the sites available to you may depend on their settings. Anthropic gave these instructions in its August 12, 2026 announcement and directs administrators to an admin setup guide.